A bioinformatician maintains a long written checklist so that labmates process their samples the way she does. People skip steps. She also has several related routines that rely on connectors, and she wonders how to hand over the whole set.

Claude Science offers two packages. Saving a pipeline as a skill lets everyone in the lab run the same steps on their own data, which replaces the checklist for a single pipeline. A plugin is the choice for bundling several skills together with the connectors they use, which suits her related routines.

Sharing either a skill or a plugin needs a Team or Enterprise plan, so she should confirm that her lab is on one of those plans.